A partner at a small law firm on Claude Enterprise wants each project's Claude spend billed back to the right client. Her first idea is to label projects with the client's full name and the nature of the dispute, so the monthly report reads clearly.

Project tags, in beta on Claude Enterprise plans, handle this kind of reporting: an Owner creates a tag such as `client_matter`, and each project holds one value for it. One caution shapes how she should label things. Every user in the organization can see tag names and tag values, so sensitive information should stay out of both. A client-matter number from the firm's own system works as the value, and the descriptive details can stay in that system. Spend then appears grouped by `client_matter` under Organization settings > Usage > Spend by project.